**Session creation outcome versus session lifecycle**

Two questions can be asked about a Managed Agents deployment execution on the Claude API: was its session created, and how did that session progress later? The record returned by the beta Get Deployment Run endpoint answers only the first, because it captures success or failure of session creation and leaves the session's lifecycle untracked. That record is the deployment run, with the object type `BetaManagedAgentsDeploymentRun`.